Two messages reach the maintainer of a hotel-review translator on the same morning. A colleague wants to see how much the translation jobs consumed and which workspaces exist. The office manager wants to know where the subscription itself is handled. The maintainer has been answering such questions from a log-parsing script and forwarded emails.

The translator runs on Claude Platform on AWS, the Anthropic-operated Claude API accessed through an AWS account, and each question has its own home. Usage, cost and workspaces appear in the Claude Console at platform.claude.com, which customers of this platform sign in to through the AWS Console. It also offers quota visibility and usage analytics. The subscription and billing are managed in AWS Marketplace at aws.amazon.com/marketplace, with AWS as the invoicing party.

The colleague therefore goes to the Claude Console, and the office manager goes to AWS Marketplace.